**The `@Claude what can you access from this channel?` check in Claude Tag**

This prompt is how an admin verifies a Google connector (Google Drive, Google Calendar, or Gmail) after adding it under **Organization settings > Claude Tag > Claude's connectors**. A connector is the shared credential that lets Claude reach a service from a channel. Send the prompt in a channel where the connector is on, and send it in a new thread:

```text
@Claude what can you access from this channel?
```

Claude replies with a list of what it can reach from that channel.